# Decision guide: update or delete a Claude Tag Bundle Domain?

A Bundle Domain allows or blocks requests in the sessions that can use a Claude Tag Bundle. When one no longer fits, the beta Claude API offers two operations on the same path:

```
POST   /v1/organizations/claude_tag/bundles/{bundle_id}/domains/{domain_id}
DELETE /v1/organizations/claude_tag/bundles/{bundle_id}/domains/{domain_id}
```

**Should the rule stay, with a small adjustment?** Use Update Bundle Domain, the `POST`. The Bundle Domain keeps its identifier, and only the fields sent are changed, because a field left out is unchanged, including inside `match`.

**Should the rule stay, with a different action?** Update handles this as well, on one condition. A change of `action` must also send `ports`, `methods` and `path_patterns`, even though other omitted fields would normally be left alone.

**Should this Bundle Domain stop deciding these requests?** Use Delete Bundle Domain. Deletion does not fix a particular outcome: the requests that the Bundle Domain allowed or blocked are then decided by what else covers them. Removing a block therefore hands the decision elsewhere, and the same is true of removing an allow.

**Is a block in place while requests still get through?** Look at other Bundles before editing this one. A Bundle attached closer to the channel can override a block.